**A colleague at my company already uses self-hosted Claude Managed Agents. Do I need to file my own access request?**

Possibly not. If you belong to a Claude Console organization that already has access, sign in to the Claude Console at https://platform.claude.com and switch to that organization. Being signed in under a different organization isn't the same thing, so check which one is selected. If none of your organizations has access, it has to be requested, since self-hosted Claude Managed Agents requires it. The request goes to your Anthropic account team. Ask your colleague which organization they use, and confirm that you're a member of it before contacting the account team.